**Design note: data handling for paused turns with Resumable Messages**

*Context.* Resumable Messages, in beta on Claude Platform, split one assistant turn across several requests. The API can pause a long response and hand back a resumption token, which the application sends later so that Claude picks up where it stopped. This note records how that mechanism relates to zero data retention (ZDR).

*Eligibility.* The feature is eligible for ZDR. That eligibility doesn't override rules attached to a model: whatever data retention requirements the chosen model has remain in force, so the model needs its own check.

*Effect of a pause.* A turn that waits between requests might look as if it would extend retention. Under ZDR it does not. The client is the party holding the token, and for that reason a pause adds no retention.

*What the token reveals.* The token is opaque. Possessing it does not let anyone read the output it contains. Our application therefore treats it as a value to save and send back, and does not try to extract text from it for display.

*Features outside ZDR.* Message threads and Message Batches aren't ZDR eligible. Turning on Resumable Messages changes nothing about that, since both are ineligible with the feature and without it. A workload that runs under ZDR gains no eligibility for threads or batches by adding resumption.

*Request requirement.* Requests that enable the feature carry the `anthropic-beta` header with the value `resumption-2026-10-08`. Beta headers are the way to reach experimental features and new model capabilities before those join the standard API.